# How to move an MCP enum from `enumNames` to `oneOf`

Older Model Context Protocol (MCP) elicitation schemas label their choices with `enumNames`, a non-standard list of display titles. MCP proposal SEP-1330 (created 2025-08-11) named that form `LegacyEnumSchema`. Its TypeScript definition is:

```typescript
export interface LegacyEnumSchema {
  type: "string";
  title?: string;
  description?: string;
  enum: string[];
  enumNames?: string[];
}
```

The doc comment on this interface directs developers to `TitledSingleSelectEnumSchema` and warns that the interface will be removed in a future version. SEP-1330 did not force an immediate change. It described its changes as non-breaking, kept the legacy form supported for the time being, and postponed the deprecated label until MCP had a proper deprecation strategy. Later protocol changes are not reflected in the proposal, so the current MCP specification decides what applies today.

Start from a legacy schema:

```json
{
  "type": "string",
  "title": "Size",
  "enum": ["s", "m", "l"],
  "enumNames": ["Small", "Medium", "Large"]
}
```

1. Leave `type` as `"string"`, and keep the optional `title` and `description` fields.
2. Build one object per choice. Put the enum value in `const` and its display name in `title`.
3. Collect those objects in a `oneOf` array.
4. Delete both `enum` and `enumNames`, because `oneOf` takes the place of the `enum` array.

The result matches `TitledSingleSelectEnumSchema`:

```json
{
  "type": "string",
  "title": "Size",
  "oneOf": [
    { "const": "s", "title": "Small" },
    { "const": "m", "title": "Medium" },
    { "const": "l", "title": "Large" }
  ]
}
```